A message from the agent in a Claude Managed Agents session reaches PHP code as a list of blocks, so it is printed block by block. The test `$block->type === 'text'` picks the blocks to show, and their text sits in `$block->text`; the rest are passed over. The list itself is `$event->content`, found on events of type `agent.message`.

```php
if ($event->type === 'agent.message') {
    foreach ($event->content as $block) {
        if ($block->type === 'text') {
            print($block->text);
        }
    }
}
```